Every morning a paralegal copies paragraphs out of a dozen contract files and pastes them into Claude one at a time. He would rather have Claude read the documents itself, and he doesn't want the originals edited along the way.

Chat in Claude Desktop on third-party (3P) covers this in two ways. For a file or two, he attaches them to the conversation, and Claude gets read-only access to them. For the whole contract folder, he adds the folder to a project in Claude Desktop and starts a new conversation inside that project. Claude can then list and read the files in it.

Both kinds of access are read-only, so Claude can't change the originals. Folder access applies only to conversations inside a project. If his administrator set `allowedWorkspaceFolders`, that list also limits which of the project's folders Claude reads.